**Q: We do a fair amount of brand clearance, and a colleague told me the Clarivate IPOne CompuMark plugin for Claude is pitched at exactly that kind of work, and that it can open full records as well as search. Did she get that right?**

She did. The Claude marketplace listing for the Clarivate IPOne CompuMark Trademark MCP server calls it "a strong fit for brand clearance, watch support, and trademark research workflows," so brand clearance is one of three uses it names. The listing bases that claim on four things users can do quickly: assess result volumes, retrieve record details, access goods text, and open full-text records. The last of these is the capability your colleague mentioned. The description of the server as a strong fit is the listing's own assessment.